Since the client secret is typed at a hidden prompt, the step that connects Claude Code to Asana's V2 MCP server belongs in an ordinary terminal and should not be issued from a Claude prompt. Before running it, the user swaps `YOUR_CLIENT_ID` for the Client ID copied from their Asana OAuth app. The Asana plugin README gives the step as a `claude mcp add` call, shown here on one line:

```bash
claude mcp add --transport http --client-id YOUR_CLIENT_ID --client-secret --callback-port 8080 asana https://mcp.asana.com/v2/mcp
```